The delivery-date check in the `quote-build` skill of Anthropic's Claude for Manufacturing plugin has five steps, worked through in order:

1. The work content the job adds.
2. What is already loaded on those work centres between now and the requested date.
3. Material lead time.
4. Outside processing lead time.
5. Whether the requested date survives all four.

The steps are set out in the skill's reference file `date-and-load.md`.